**No invoice behind the axis**

A developer at an escape-room booking company is asked by his manager to find the bill that backs a cost chart in Anthropic's cost-optimization guide for Claude Platform. The chart's axis has a label he has not seen before.

That label is "notional USD". A chart marked this way reports a calculated cost: Anthropic takes each request's token counts and prices them at the stated per-token rates. The amounts are not read from invoices. For Claude Sonnet 5, the rates are $2 USD per million input tokens and $10 USD per million output tokens, so a request with 10,000 input tokens and 1,000 output tokens at those rates appears as $0.03.

To compare the booking assistant with such a chart, he multiplies its token counts by the same rates. Some other figures use a different basis; the WideSearch cost-concentration chart was costed from per-request billing records.